# Telling apart two 400 errors about thinking in Claude Code

Two API rejections in Claude Code both mention a `thinking` field, yet one is a software version problem and the other is a sizing problem.

## A version problem

```text
API Error: 400 ... "thinking.type.enabled" is not supported for this model. Use "thinking.type.adaptive" and "output_config.effort" to control thinking behavior.
```

The client predates the selected model's minimum version and sent a thinking configuration that the model has stopped accepting. In Claude Code, the remedy is `claude update` followed by a restart. Where an upgrade is out of reach, `/model` lets you fall back to Opus 4.6 or Sonnet 4.6.

An application built on the Agent SDK needs a newer SDK package instead:

| Model | Minimum Agent SDK version |
| :- | :- |
| Opus 4.8 | TypeScript v0.3.154, Python v0.2.88 |
| Sonnet 5 | TypeScript v0.3.197 |
| Opus 5 | TypeScript v0.3.219 |
| Opus 5.5 | TypeScript v0.3.280 |
| Sonnet 5.5 | TypeScript v0.3.284 |

## A sizing problem

```text
API Error: 400 ... max_tokens must be greater than thinking.budget_tokens
```

This one compares two numbers. The budget configured for extended thinking is bigger than the longest response allowed, which would leave the answer no space. Increase the `CLAUDE_CODE_MAX_OUTPUT_TOKENS` environment variable until it exceeds the thinking budget.

The field name is the quickest clue: `thinking.type.enabled` points to an outdated Claude Code or SDK package, and `thinking.budget_tokens` points to an output limit set too low for the budget.